A front-end developer likes chatting with Claude Code in a side panel while adjusting layouts, but switches to the command line for longer refactors. His project is open in VS Code attached to a Docker environment, and he worries that he will have to maintain two configurations, or that the panel secretly runs on his host.

Neither happens. When VS Code is connected to a dev container, the isolated Docker environment that holds the project's tools, Claude Code can be used in two ways. He can open the Claude Code extension panel, or type this in the integrated terminal:

```bash
claude
```

The panel and the terminal session both run inside the container, and both use the same `~/.claude` configuration. He can choose whichever suits the task without setting up a second configuration directory.